**Q: Zoom Layers API: what do I put in the config call?**

The Layers API reference in the partner-built Zoom plugin (anthropics/knowledge-work-plugins) lists fourteen required capabilities, which a Zoom app declares in `zoomSdk.config()` with `version: '0.16'`. The list includes the methods for reading, starting and closing a rendering context, the draw and clear pairs for participants, images and the webview, the messaging pair `postMessage` and `onMessage`, `sendAppInvitationToAllParticipants`, and two handlers, `onMyMediaChange` and `onRenderedAppOpened`.

```javascript
await zoomSdk.config({
  capabilities: [
    'getRunningContext',
    'runRenderingContext', 'closeRenderingContext',
    'drawParticipant', 'clearParticipant',
    'drawImage', 'clearImage',
    'drawWebView', 'clearWebView',
    'postMessage', 'onMessage',
    'sendAppInvitationToAllParticipants',
    'onMyMediaChange',
    'onRenderedAppOpened'
  ],
  version: '0.16'
});
```